**Editing, running or abandoning a history match in Claude Code's classic renderer**

Having found an old prompt with the inline `Ctrl+R` search in Claude Code's classic renderer, you may want to adjust it before sending; for that, accept it with `Tab` or `Esc`. Avoid `Enter` in that case, because it runs the match at once. Note that `Esc` does not back out of this search. To leave and get back what you had typed before, use `Ctrl+C`, or press `Backspace` when the query is empty to cancel.